Editors at a student newspaper submit drafts with source links, and an agent is supposed to open each link and confirm the quotes. The prototype did this on the Claude API. While planning a move to Amazon Bedrock, the developer notes that built-in search is missing there and assumes that opening a known address is unaffected.

It is affected. In Claude Managed Agents (beta, header `managed-agents-2026-04-01`), retrieving content from a URL is the job of the built-in `web_fetch` tool, and Amazon Bedrock lacks it just as it lacks `web_search`. The alternative named for Bedrock, AWS's Web Search Tool through Amazon Bedrock AgentCore Gateway, is for web search.

To keep `web_fetch`, the agent stays on the Claude API or moves to Claude Platform on AWS. Another route is a custom tool, which the application runs itself; its name cannot match a built-in tool name such as `web_fetch`.